**New to all this. Who is Motion Creative Analytics actually meant for?**

Marketers are the intended users. Motion Creative Analytics is a plugin in the Claude marketplace that connects Claude to a user's Meta ad data, and its listing states the aim this way: "Motion helps marketers make faster, data-driven decisions about what to create next." That sentence is Motion's own claim about its product. The decision it points to is a forward-looking one, namely which ad creative to make next. The listing describes the inputs available through the plugin as creative performance across campaigns, competitor ad libraries, demographic breakdowns, creative transcripts and performance reports.